Dele, a platform engineer at a regional newspaper, wants to pull the identifier of a parent channel from the Terraform data for the newsroom's Slack workspace. He guesses an attribute name with "parent" in it, and the guess fails.

The word "parent" appears only in the name of the enclosing source. In the Anthropic Terraform provider, currently a public beta, the `anthropic_beta_claude_tag_slack_workspace` resource has per-setting entries under `sources`, and the `slack_parent_channel` source inside them has one attribute: the read-only string `slack_channel_id`. It holds the parent channel's identifier, which starts with `slch_`. Dele finds it under the guest policy, instructions and model entries:

```text
sources.guest_policy.slack_parent_channel.slack_channel_id
sources.instructions.slack_parent_channel.slack_channel_id
sources.model.slack_parent_channel.slack_channel_id
```

The `slack_channel` source uses the same attribute name and prefix, so the path is what tells the two apart.